# Porting a stream parser between `/v1/messages` and `/v1/chat/completions`

A team that uses linked billing (Claude Platform OAuth, beta) to charge Claude API requests to customers' organizations has to detect one failure that no status check reveals. When `linked_organization_billing_unavailable` cuts a streamed reply, the HTTP status is already `200`. Each endpoint signals the cut differently.

| | `/v1/messages` | `/v1/chat/completions` |
| --- | --- | --- |
| Carrier | An `error` event | The last `data:` line, holding an OpenAI error object |
| Field with `billing_error` | `error.type` | `error.code` |
| Specific code | `error.details.error_code` is `linked_organization_billing_unavailable` | Not sent |
| Other sign | The Anthropic SDK's class for a `402` doesn't catch it | No `[DONE]` follows |

A parser copied unchanged from the Messages endpoint would look for `billing_error` in `error.type` and miss it on Chat Completions, where that value sits in `error.code`.

The advice shown to the customer carries over. A cut after Claude has begun replying usually means that the organization's credit ran out, although a suspension can do the same, so ask them to buy credits or check their account. The same code before any reply means that Anthropic can't bill the organization, for example because it's suspended, and the response omits the reason. In that case, ask them to check their Claude account and billing status. If you also make non-streamed calls, both situations surface as HTTP `402`, and the customer should get both suggestions.

The charging rule is independent of the endpoint. The reply that was cut is billed to no one, while a step that the request had already finished, such as Claude's turn before a web search, is billed to the customer.